Keeping the input stream open for a `can_use_tool` permission handler takes one more step when the installed Python Agent SDK is older than 0.2.140. Code that calls `query()` with such a handler, for example to review Bash commands that request unsandboxed execution, also has to register a hook whose return value is `{"continue_": True}`. The hook to register is `PreToolUse`, and the step is tied to versions before 0.2.140.